`--plugin-url` is a Claude Code flag that takes the address of a plugin's `.zip` archive, such as a build artifact your CI publishes. Claude Code downloads the archive at startup and loads the plugin for one session.

```bash
claude --plugin-url https://example.com/my-first-plugin.zip
```

To load several, repeat the flag or pass the URLs space-separated in one quoted argument. Point it only at archives you control or trust.